**Is there an Anthropic talk about using Claude for phone-based customer service, and who's in it?**

Yes. Anthropic's site, claude.com, hosts an on-demand webinar titled "Voice and Intelligence: Building the Human Interface for Customer Experience." It has two speakers. Nikhil Gupta is CTO and Co-Founder of Vapi, and Marius Buleandra works on the Applied AI Team at Anthropic and is also listed as a former YC founder. The session is framed as a conversation between them about what happens when real-time voice meets frontier intelligence, and about the new opportunities that combination opens for every customer conversation.